Ravi, a platform administrator, sees a laptop contact a host that isn't on his outbound allow list each time its owner sends a chat message. The user recently started using a plugin, and Ravi suspects a bug in the allow list.

The allow list isn't at fault. In Claude Desktop on third-party (3P), a plugin that a conversation loads can include hooks, which run a command, and mods, which run code. Both receive prompts and tool results. A hook's command and a mod's code run on the device as the user, outside the sandbox. The `allowedEgressHosts` setting and the organization's tool policies don't apply to the requests that hooks and mods make themselves.

Tightening `allowedEgressHosts` won't stop this traffic. Ravi should read what the plugin's hooks and mods run and where they send data.